**How do I tell which prices the SDK used for a model?**

*We have a `modelPricing` table configured, and I'd like to confirm that the Claude Agent SDK's cost estimates use it and not list prices. Is that reported anywhere?*

It is. Each entry in `modelUsage`, the per-model map on the result message, has a `costBasis` field naming the price table that priced that model's latest request. There are three values:

- `list`: list price was used.
- `managed`: a `modelPricing` table was used.
- `unknown`: neither one matched the model ID.

You want to see `managed`. The field describes only the latest request for that model, not every request in the call. It requires Claude Code v2.1.246 or later. Whichever value appears, the cost figure remains a client-side estimate.